The `zoom-meeting-sdk-ios` skill in the partner-built Zoom plugin for Claude is marked as not user-invocable, and it lists seven trigger phrases. Both settings appear in the front matter of its `SKILL.md` file. The phrases name the SDK, the two UI options, and joining or starting a meeting on iOS:

```yaml
user-invocable: false
triggers:
  - "meeting sdk ios"
  - "zoom ios sdk"
  - "mobilertc ios"
  - "ios default ui"
  - "ios custom ui"
  - "join meeting ios"
  - "start meeting ios"
```